**Worked example: agents along the life of a ticket at Cyera**

Joe Tustin, Cyera's Principal Technologist for Applied AI, described three agent workflows in an interview about the company's use of Claude Cowork. Each one touches tickets at a different point.

*Before a ticket is accepted.* Suppose someone submits a request to the design team and leaves out the Figma file. Tustin saw this happen: a ticket that should have been easy went back and forth four times over a missing URL. Cyera now has gatekeeper agents, which check a ticket for errors before it is allowed into Asana.

*While tickets are open.* The team used to spend at least an hour every week in a meeting going through tickets. Participants now each have an Asana agent, and the agent belonging to the call's manager reaches out to the rest to confirm that everything is current. According to Tustin, the call runs more smoothly and the manager saved around 12 hours a week.

*When a ticket needs creating.* Cyera's privacy and GRC (governance, risk and compliance) analyst produces highly technical content that goes out of date when a new policy is released. Whenever he posts something new, his Claude agent scans everything ever posted in that domain, calls out what has become outdated, opens tickets, and assigns them to him to fix. Tustin said that work the analyst might have done once a month now runs automatically every week.